Setting `sandbox.autoAllowBashIfSandboxed` to `true` in Claude Code makes most sandboxed shell commands in Claude Desktop Code sessions run without asking the user for approval. A sandboxed command is one that runs under network or filesystem limits. The effect covers most of these commands and not all of them, so some prompts can remain. The setting is off by default. When it is placed in Claude Code managed settings, those settings can replace the sandbox that Claude Desktop supplies.